Lena runs live online fitness classes over Zoom, and her developer has offered two ways to be told when someone joins a class. She asks why one of them is supposed to be quicker.

The WebSockets skill in the partner-built Zoom plugin for Claude, in Anthropic's knowledge-work-plugins repository, explains the difference through how each method connects. According to the skill, Zoom WebSockets use a persistent, bidirectional connection. They are stateful, meaning the connection is maintained, and their latency is lower because there is no HTTP overhead. Zoom webhooks are one-time HTTP POSTs. They are stateless, with each event independent of the others, and their latency is higher because every event needs a new connection. For Lena's join notices, the skill's comparison puts WebSockets ahead on delay, since the events arrive over a connection that is already open.